Keeping Claude off across a Slack workspace doesn't prevent a single channel in it from switching Claude on. Writing instructions for that channel works differently: they supplement the workspace's instructions, so both sets apply. The two outcomes differ because Claude Tag, the feature in which Claude answers Slack mentions in the thread, gives each setting its own inheritance rule. Claude Enterprise organizations manage these values with the beta Claude Tag API.